Before deleting a memory store directory that blocks a mount on a self-hosted Claude Managed Agents (beta) host, find out who owns it. A directory in use by a session that a worker is still running must stay, and it disappears once that worker is done with the session. One abandoned by a worker killed before teardown should be removed by hand, and edits in it that never synced are lost. Both situations produce the same worker log line, which names the directory: `something already exists at the memory store's path`.